Picture a Claude API response with status 529 that has neither an `x-should-retry` nor a `retry-after` header. The SDK retries it, because without `x-should-retry` every status from 500 up qualifies, along with 408, 409, 429, timeouts, and connection errors. One exception applies: some create methods in the Go SDK are retried in fewer cases. With no `retry-after` to follow, the pause falls between 0.5 and 8 seconds and is chosen by exponential backoff.